**Reading guide: what the example verticals teach about Claude Commerce Agents backends**

Anthropic's anthropics/commerce-agents repository ships four runnable verticals, and a developer implementing `StorefrontBackend` or `MerchantBackend` can use them as references. Those two classes translate a business's systems into the records that the shopping agent and the merchant agent read. The binding contract is found in the method docstrings of each role's `backend.py` and `types.py`; the examples show that contract in use.

**Retail and telecom** show the whole backend guide running: identity and credentials, ordered flows, checkout, products with options, and missing figures.

**Entertainment** illustrates two things. The first is rule enforcement in the backend. Its ticketing engine applies hold limits, expiry and ownership, and an executor subclass relays what the engine says to the model. The second is catalog structure. A variant is a record distinguished from its siblings by option values, and siblings that differ in more than that are not variants. Ticket tiers with their own sections and fees, like plan tiers with their own allowances, remain separate records grouped by an attribute, and this example does it that way.

**Travel** illustrates prices computed per request. A nightly rate depends on the dates searched, so the request's dimensions arrive as search filters and the record that comes back is a quote for that context. A fare for a party size or a seat is treated the same way. One allowance exists: if a booking engine stocks and prices its room types apart, it may list them as variants of a property.

A related rule concerns several sellers offering one product at different prices. Each record has a single price, so the backend returns the offer it would sell or lists each offer separately.